A research team that has applied for free Claude API credits may need to start before its application is looked at. Buying API credits in the meantime is allowed, and a pending application does not block the purchase. The wait arises because Anthropic evaluates entries once a month, on the first Monday. That timing is the regular evaluation schedule of Anthropic's AI for Science Program.